**Offering Claude a stock-price lookup**

Suppose your application can fetch a current share price and you want Claude to be able to ask for one. Describe the function's single argument, a ticker symbol, as a string property, list it under `required`, and wrap it in an `input_schema`. Add a name and a sentence of description. The result is a client tool definition, passed in the Claude API's `tools` array, which the beta token counting endpoint also accepts:

```json
[
  {
    "name": "get_stock_price",
    "description": "Get the current stock price for a given ticker symbol.",
    "input_schema": {
      "type": "object",
      "properties": {
        "ticker": {
          "type": "string",
          "description": "The stock ticker symbol, e.g. AAPL for Apple Inc."
        }
      },
      "required": ["ticker"]
    }
  }
]
```